**Worked example: reading a Pinecone query response**

This example follows one search from the Claude Cookbook's Pinecone retrieval-augmented generation (RAG) recipe, a Python notebook published February 18, 2024 for the older claude-2.1 model. The Pinecone index holds Voyage voyage-2 embeddings of Amazon product descriptions, `vo` is the Voyage client, and the shopper's question is embedded and searched as written.

```python
USER_QUESTION = (
    "I want to get my daughter more interested in science. What kind of gifts should I get her?"
)
question_embed = vo.embed([USER_QUESTION], model="voyage-2", input_type="query")
results = index.query(vector=question_embed.embeddings, top_k=5, include_metadata=True)
```

The Voyage result's `.embeddings` goes in as the search vector, and `top_k=5` produces five matches. They came back with the highest score first:

| id | product | score |
|---|---|---|
| `description_1771` | Scientific Explorer My First Science Kids Science Experiment Kit | 0.772703767 |
| `description_3133` | Super Science Magnet Kit | 0.765997052 |
| `description_1792` | BRIGHT Atom Model - Student | 0.765654 |
| `description_1787` | Thames & Kosmos Biology Genetics and DNA | 0.765174091 |
| `description_120` | Educational Insights Nancy B's Science Club Binoculars and Wildlife Activity Journal | 0.765075564 |

The scores fall between roughly 0.773 and 0.765. Four of the five products are categorized under Science Kits & Toys, and the fifth is a pair of binoculars with an activity journal.

These results sit in a list called `matches`. Each entry in that list has four fields: `id`, `metadata`, `score` and `values`, and `values` was an empty list for every match. Two more top-level fields accompany the list. `namespace` was an empty string, and `usage` reported `{'read_units': 6}` for this five-result query.